**Who can forge the pr-review-crew approval check**

Anyone with permission to push a branch can write a new workflow that sets the crew's required check on whichever pull request they choose, and workflow runs from a fork can set it on that fork's commits. The CI README of Anthropic's pr-review-crew quickstart gives the reason: although GitHub lets only apps, not people, create or edit check runs, every workflow in the repository acts as the same GitHub Actions app. The check exposed in this way, when GitHub Actions is its source, is `review-crew / people`, which counts human approvals.